A support lead wants her team's @claude agent to work with their monitoring service and wonders which parts of that service's API are documented for it. The answer is in Anthropic's claude-tag-plugins GitHub repository, where each SaaS service is its own plugin. The datadog plugin includes a skill named datadog-api, and that skill's reference file, `datadog/skills/datadog-api/references/api.md`, is a Datadog REST API endpoint reference.

Its table of contents lists fourteen areas: validation and org, metrics, logs, monitors, downtime, dashboards, SLOs, events, APM/traces, incidents, notebooks, hosts and tags, users and teams, and RUM. In areas such as metrics, logs and monitors, entries give the HTTP method and path, often with parameters or a sample body. The file also points to Datadog's official documentation at `https://docs.datadoghq.com/api/latest/`.